**Write tools in the Microsoft 365 connector**

Write tools are an optional part of the Microsoft 365 connector that let Claude act on a member's behalf. With them enabled, Claude can:

- send email
- manage drafts and calendar events
- update mailbox settings
- create and update files in OneDrive and SharePoint
- send messages in Microsoft Teams

Enabling them has no effect on the connector's read and search tools, which work the same either way.